# How Claude Tag is customized: scopes and four layers

Claude Tag is Claude working in Slack channels, and its customization attaches to places, not to people. The unit is the *scope*: a channel, a workspace, or the whole organization. Nothing is configured per user. As a result, one agent can behave one way in an engineering channel and another way in a support channel.

Four layers shape what happens within a scope, and each is set in a different place:

1. **Connectors** give Claude reach into other systems.
2. **Plugins and skills** are instructions that teach Claude to use a tool or to follow a process. A plugin is a bundle of one or more skills.
3. **Custom instructions** are standing guidance read in every session at the scope.
4. **Channel memory** is the set of facts Claude saves as it works in a channel.

The layers fall into two pairs. Connectors and plugins determine what Claude *can do*. Instructions and memory influence *how it does it*.

Plugins and skills can be set in four places: the **Skills and plugins** tab under **Claude's access**, a bundle, a skills repository, or the channel's Configure page.

Channel memory is the most open layer. It needs no settings page and no admin role, because anyone in the channel shapes it by telling Claude, for example with "remember for this channel: post reports as a table." It ranks below custom instructions, so when a saved fact and a custom instruction disagree, the instruction wins.